An operations manager at a publishing house handles data exports and sharing settings for her team's Claude Enterprise organization. Her new task list also includes "hook up our Microsoft labels," and she wonders whether the same access covers it.

It covers the first job only. The Data and privacy page in organization settings opens for a custom role that has the Privacy admin permission, at View or Manage, provided the member's role is set to "Custom." Manage is the level that lets her run data exports and change sharing settings.

Sensitivity labels fall outside the Privacy permission. Connecting a Microsoft Entra tenant and choosing which labels to block are both Owner-only actions, so she needs an Owner or Primary Owner to do that part.